**Tracing invalid thinking to code that rewrites assistant turns**

Thinking can become invalid on a preserved thinking model such as Claude Sonnet 5.6 even when nobody edited the prompt. The Claude API expects each response's whole `content` array back in order, including thinking blocks with empty text, whose `signature` holds the encrypted reasoning. Blocks that went missing because their type was unknown, or that were merged, split, or reordered, point to a serializer. A missing empty-text thinking block can point to a custom stream parser, a loss that the Claude SDK's stream helpers avoid.